**Q: Ported my chat app to Amazon Bedrock. Same request, now a 400 error. I have `cache_control` at the top level for prompt caching. Why?**

The top-level `cache_control` field turns on automatic caching, in which the API places the cache marker at the end of each request. Amazon Bedrock (`bedrock-runtime`) returns a 400 error for that field on models without automatic caching there.

For those models, put the marker on the newest message yourself on every turn. The method depends on which Bedrock API you call:

- **InvokeModel:** add `cache_control` to the end of the newest message.
- **Converse:** add a `cachePoint` after the end of the newest message.

A marker left on an older message leaves the messages after it uncached.